Four capabilities set the `ant` CLI, the Claude API's command-line tool, apart from plain `curl`:

1. It builds request bodies from typed flags or from YAML on stdin, so no JSON is written by hand.
2. An `@path` reference inlines a file's contents into a string field.
3. A built-in `--transform` query extracts fields from the response.
4. List endpoints are paginated automatically.